Claude Haiku 5.5 requests are priced under long context pricing, so the rates to apply are the ones for each request's prompt length. Cache reads and cache writes count toward that length. A separate adjustment concerns `usage.speed` in a Claude API response: when its value is `"fast"`, use the fast mode rates. Fast mode is set with `speed: "fast"` on Claude Fable 5.2 or Claude Opus 5.5 and bills at twice the standard token prices.